# Troubleshooting: an MCP tool call in Claude Code aborts after a period of silence

**Symptom.** A long-running tool call to an MCP (Model Context Protocol) server ends with an error well before the overall limit in `MCP_TOOL_TIMEOUT`.

**Cause.** Claude Code runs an idle check on MCP tool calls. If the server sends neither a response nor a progress notification for the length of the idle window, the call aborts. Network servers get 300000 ms (5 minutes) by default and stdio servers get 1800000 ms (30 minutes). The check covers stdio, HTTP, SSE, WebSocket, and claude.ai connector servers. IDE servers and SDK in-process servers are outside it, and stdio servers were exempt before v2.1.203.

**Fix for one server.** Give that server a `timeout` in `.mcp.json`. A value of 1000 or more lifts that server's idle window to at least that value.

**Fix for all covered servers.** On v2.1.187 or later, override the defaults with a value in milliseconds:

```bash
export CLAUDE_CODE_MCP_TOOL_IDLE_TIMEOUT="600000"
claude
```

A value of `0` switches the idle check off. Anything under 1000 becomes one second, and the value can't exceed the effective `MCP_TOOL_TIMEOUT`.

**A similarly named variable.** `CLAUDE_CODE_MCP_TOOL_DISCOVERY` (v2.1.333 or later) governs request metadata rather than timing. With `1`, most MCP servers are told when tool search or Code Mode is on, through `com.anthropic/tool-search` and `com.anthropic/code-mode` keys in the `_meta` of `tools/list` requests. Claude Code can send these keys by default, and `0` omits them. Project and local settings can't change this variable, because Claude Code ignores it there.